**Checking whether Anthropic is fetching an issuer's keys**

To see how Anthropic's polling of an OIDC issuer's JWKS is going in Claude API workload identity federation, retrieve the issuer or list issuers; archived ones are included. Three values describe the state: failures in a row since the last success (`consecutive_failures`), completion time of the latest good fetch (`last_fetched_at`), and the next scheduled attempt (`next_poll_at`, null while paused). Expect the whole object typically to be null when keys are inline, since no polling happens, before polling has begun, or during temporary unavailability. The object is the issuer's `poll_status` field.